Giving a Terraform-managed Claude Managed Agents agent on Amazon Bedrock a different IAM role for its sessions means a replacement, not an edit: the resource is destroyed and then re-created. No in-place update exists for that setting. The setting in question is `execution_identity`, a required argument of `anthropic_beta_bedrock_agent` in the Anthropic Terraform provider, which has this shape:

```terraform
execution_identity = { aws_role = { role_arn = "<role ARN>" } }
```